**Worked example: keeping a fallback position across Go worker processes**

A queue-based service calls the Claude API with `betafallback.BetaRefusalFallbackMiddleware()`, the Go SDK's beta middleware for retrying refused requests on a list of fallback entries. Each turn of a conversation may land on a different process.

On an early turn the requested model refuses, and a fallback entry takes over. The conversation's `BetaFallbackState` now holds the position of that entry, and further requests that share the state start there. The state exists only in memory, though, so the next process knows nothing about it. The fix is to save the index and set it on a fresh state:

```go
// first process, after the turn: store this with the conversation
saved := state.Index()

// second process, before the next turn
restored := &betafallback.BetaFallbackState{}
restored.SetIndex(saved)
// pass betafallback.WithBetaFallbackState(restored) with the request
```

If the second process passed no state, the request would start at the originally requested model. Go is the one SDK that logs no warning for this. The other six log one.

Now suppose a deployment trims the fallback list. The saved value is a position in the list and doesn't name a model, so a state used with a shorter list raises an error. Review stored indexes when you remove entries.

The same technique uses different names elsewhere. Python, TypeScript, PHP, and Ruby expose `index`, C# exposes `Index`, and Java has `index()`.